**What does the call that kicks off a multiagent run look like? I expected some special flag or a list of participants.**

Neither is needed. In Claude Managed Agents (beta), you create a session that names the lead agent, and the agents it can delegate to come from the lead's own definition. Add `vault_ids` when any agent needs MCP credentials. In Python:

```python
session = client.beta.sessions.create(
    agent=lead_agent.id,
    environment_id=environment.id,
    vault_ids=[vault.id],
)
```

From there the lead delegates as needed to the agents in its `subagents.predefined_agents` list. It can also delegate to inline agents, which are unsaved agents it defines when handing out work; these are on by default and stay available until you turn them off. If no MCP server needs authenticating, `agent` and `environment_id` are enough.